**Swapped my primary model to `claude-opus-5-6` and left the `Fallbacks` list in my C# request alone. Could that list be behind the 400s?**

It could be. Fallback models are a beta feature, and a Messages API request to Claude Opus 5.6 may name only permitted fallback models in its list. If an entry isn't permitted, the request can return a 400 error. Check each model in your list against the ones permitted for Claude Opus 5.6, and remove or replace any that aren't. The field is `Fallbacks` in the C# and Go SDKs and `fallbacks` elsewhere. The rule holds for every starting model, so a list that worked before the switch still needs checking.